**`duplicate.OfUser.Content` writes through to the original (Claude API, Go SDK v2)**

`OfUser` is a pointer field of type `*UserMessageParam` on the `MessageParam` union in v2 of the Claude API Go SDK (API version `2026-10-21`). Copying the union value copies that pointer, so both values refer to one underlying message:

```go
duplicate := original
duplicate.OfUser.Content = blocks // original changes too
```

This differs from v1, where `MessageParam` was a plain struct and assigning `duplicate.Content` affected the copy alone.